Lower spending on web-connected Claude applications came from two directions on February 17, 2026. Sandboxed code execution on the Claude API stopped carrying a charge whenever it is paired with web search or web fetch, though using it standalone is priced separately. Token cost also fell, and performance improved, because code can now screen search and fetch results ahead of the context window. That screening step is called dynamic filtering.